Jonah is building an internal HR question-answering agent and has started writing code inside the agent's container to check whether each employee's login token is valid. A teammate reviewing the pull request asks whether that check is in the right place.

For a hosted Claude Agent SDK agent, it belongs one step earlier. Inbound authentication goes at a gateway placed in front of the agent container. The gateway validates the user's token, and only requests that have already been authenticated are passed along. The agent should not be the component that validates user tokens.

So Jonah removes the token-checking code from the container and configures the check at the gateway. His application still exposes its HTTP or WebSocket port, receives the pre-authenticated requests there, and calls the SDK internally to run the agent for each one.